The Claude Tag Activity Feed receives an event when a Claude Tag Bundle's repositories change. A Bundle has a write access list and a read-only list of GitHub repositories that Claude can work with wherever the Bundle is attached in Slack. Claude Enterprise organizations, the only ones with access to the beta Claude Tag API, can update those lists through the API. The Claude Tag Activity Feed events reference is the place to look up the event that a repository change records.